**Detached a Bundle from a channel and Claude can still use its tools. Why?**

*I assumed detaching was a full revoke. I removed Support tools from our support channel through the Claude Tag API, but the access is still there.*

A detach deletes one attachment and nothing more. Each attachment of a Bundle (a named set of access for Claude) to a Slack channel or workspace is a separate Bundle target. If another target still covers the channel, Claude keeps the Bundle's access through it.

Check the workspace first: a Bundle attached to a workspace also reaches its channels, public and private. Look up where the Bundle is attached to find any remaining targets, and detach those that grant access you want gone. This applies to the Claude Tag API beta, available to Claude Enterprise organizations only.